Before recommending a new tool to her department heads, an HR director asks a simple question: if staff use Claude for onboarding questions, policy lookups and drafting, what makes the answers something people can rely on in each of those jobs?

Guru's marketplace listing for Claude gives its answer in two features. It says the Guru MCP Server, which connects Claude to a company's knowledge in Guru, comes with built-in verification and lineage. Guru claims these make it easy for Claude "to deliver answers you can trust across every workflow." The director should note that this is how Guru describes its own product, and that the claim of trust rests on those two named features. The listing, with its "Add to Claude" link, is at claude.com/marketplace/plugins/guru.